**A Claude Code permission prompt tool fails only around 40 KB of input**

When smaller calls go through but inputs of roughly 40 KB or more fail, look at whether your `--permission-prompt-tool` tool echoes the input back. Keep the copy out of both places it could go: the `updatedInput` field of an allow and the `message` of a deny. Modifying so large an input first requires a higher output limit for the prompt tool. The symptom this advice covers is Claude Code's `Permission prompt tool returned an invalid result` error.